**Q: Existing customers are often my best source of new sales. I assume lead-triage ranks them alongside new leads when they've been active lately?**

It doesn't. One of the approval gates in the lead-triage skill, from Anthropic's Small Business plugin, tells Claude never to include contacts whose lifecycle stage is `Customer` or `Evangelist` in the lead list. The rule is stated without an exception for recent activity.

The list is built from HubSpot contacts with `lifecyclestage` equal to `Lead` or `MQL` and `hs_lead_status` not equal to `Unqualified`. The skill also names "customer contamination" among the edge cases covered by its file `reference/gotchas.md`.